**If I set `MCP_SDK_GENERATION=v1`, I still get the old v1 MCP client, right?**

Not since Claude Code 2.1.323. That release removed the v1 MCP client, so there is nothing of it left to switch to. The setting is still accepted, but `MCP_SDK_GENERATION=v1` now runs the v2 MCP client in a compatibility mode. The changelog names two things that the mode does differently: it uses an earlier handshake, and it relaxes the OAuth sign-in checks. So whether or not you set the variable, the client talking to your MCP servers in 2.1.323 is v2.